An operations manager at a media company is cataloging the add-ons her staff use with Claude. For the video editor, she already has the editing and export entries and still needs those for browsing stored work and tracking tasks. The Descript plugin for Claude lists these drive, project and job tools in its marketplace entry:

```
search_drive
list_projects
get_project
list_folders
get_drive_info
open_descript
wait_for_job
list_jobs
cancel_job
report_upload_status
send_feedback
```

That makes eleven names, all written in lowercase with underscores. Three contain "job" (`wait_for_job`, `list_jobs`, `cancel_job`), two contain "drive" (`search_drive`, `get_drive_info`), and two contain "project" (`list_projects`, `get_project`). They appear alongside editing, import and export tools such as `import_media` and `export_timeline`.